**First step when auditing an eval for a Claude API project?**

Confirm that it runs. Before any deeper auditing, execute the eval once end-to-end on a handful of cases, or find a recent results file showing that it ran. The reason is practical: a surprising number of eval-quality discussions turn out to be about code that does not currently run. A small run is enough here, since the goal is only to see cases go through the runner and the grader and come out scored. Once you have that run or a recent results file, move on to examining the cases, harness, metrics and grader.